The ip-renewal-watcher agent is the scheduled agent of the `ip-legal` plugin in Anthropic's claude-for-legal repository. By default it runs weekly. It watches the portfolio register, computes the renewals, affidavits and maintenance due in the next 90 days, and posts a ranked deadline report. The plugin distinguishes agents like this one, which run on a schedule, from its commands, which run only when the user invokes them.